On a model object from the Claude Models API, `max_tokens` means the maximum number of output tokens the model can produce, while `max_input_tokens` means the model's context window. Both values are integers. The similar names are easy to confuse, so it helps to see them side by side in the Anthropic Python SDK:

```python
m = client.models.retrieve("claude-opus-4-8")
m.max_input_tokens   # context window (int)
m.max_tokens         # max output tokens (int)
```